Under Recommended next steps, the memo of the `fto-triage` skill in the ip-legal plugin of Anthropic's claude-for-legal repository lists a full freedom-to-operate (FTO) study by patent counsel as the first-line recommendation. The exception requires two conditions together: the search found nothing, and a comprehensive search already ran. The memo also routes the matter to the patent outside counsel named in the practice profile at `~/.claude/plugins/config/claude-for-legal/ip-legal/CLAUDE.md`.